**After `pause_turn`, a server timeout or `max_tokens`**

A Claude API response that stops with `pause_turn` has something in common with one that runs into the server timeout or uses up `max_tokens`. For all three, the API can treat the turn as paused and hand back a resumption token that lets a later request continue it. This happens on requests that enable Resumable Messages, a beta feature intended for long responses, and short responses might receive no token.